**Q: I've been loading Token Weather with `--plugin-dir` every time. Is there a marketplace I can install it from instead?**

There is a local one. The `claude-code/mods` folder of the anthropics/claude-code-playground repository can be added to Claude Code as a marketplace named `claude-code-playground-mods`. From inside that folder in your clone, run:

```bash
claude plugin marketplace add ./
claude plugin install token-weather@claude-code-playground-mods --scope user
```

The first command adds the folder as a local marketplace, and the second installs the Token Weather mod at user scope. The repository's other mods, `blast-radius` and `replay-theater`, are in the same folder. Token Weather requires Claude Code 2.1.287 or later and a terminal.